When a significant exception turns up in a plant's morning numbers, Claude for Manufacturing does not respond with a re-optimised schedule for the whole day. It offers a single, specific reschedule or changeover move per significant exception, with the consequences of that move traced through. The plugin describes this as "drafted not applied", so nothing changes on the schedule as a result of the run. This behavior belongs to the plugin's `daily-production-report` skill.